Before any Claude Managed Agents session can run, an agent has to exist for it to point at. The agent holds the model, the system prompt and the tools. It is persistent, so a production application creates it during setup, stores its ID and keeps the creation call out of the request path. Ruby code makes one with `client.beta.agents.create`, spelling the prompt keyword `system_:` with its trailing underscore.

```ruby
agent = client.beta.agents.create(
  name: "Coding Assistant",
  model: :"claude-opus-5-6",
  system_: "You are a helpful coding assistant.",
  tools: [
    {
      type: "agent_toolset_20260401",
      default_config: {permission_policy: {type: "auto"}},
      configs: [
        {name: "web_fetch", enabled: false},
        {name: "web_search", enabled: false}
      ]
    }
  ]
)
puts agent.id
puts agent.version
```